**What happens to an srt command when its launcher dies**

When the process that launched a sandboxed command crashes or is killed mid-run, Anthropic Sandbox Runtime (srt) on Windows (alpha) immediately terminates the command along with every process it started. "No session is running" therefore means that no sandboxed process is running. The event surfaces as `session_ended` from `parseWindowsSandboxError` and as exit code 26 from `srt-win exec`, the component that watches the launching process.